**How Code Review produces findings**

Code Review, the Anthropic-hosted pull request service on Team and Enterprise plans, uses a set of review agents. They analyze the diff against the full codebase instead of looking at the changed lines in isolation. The findings are deduplicated and ranked, then posted as inline comments on the specific lines. Each comment is tagged by severity and carries an explanation and a suggested fix. A summary table also appears in the check run.